**I saved half of Claude's reasoning before the stream errored out. Surely I can feed it back so the thinking isn't wasted?**

No. A message streamed from the Claude Messages API may be made of several content blocks, such as `text`, `tool_use` and `thinking`, and they don't all survive an interruption. A `thinking` block cannot be partially recovered, and neither can a tool use block. The point you can resume from is the most recent text block.

How you pass that text back depends on the model: inside a user message with an instruction to continue for Claude 4.6 and later, or as the start of a new assistant message for Claude 4.5 and earlier. If the request used structured outputs or strict tools, drop the partial output entirely and repeat the request.